**Q: Which operations on event subscriptions does the Sendcloud plugin give Claude?**

The Claude marketplace listing for Sendcloud, a shipping platform, groups these tools under the `event-subscriptions` prefix. They act on two kinds of object, connections and subscriptions, and each kind has tools to get one, list them, patch (update) one and delete one.

For connections:

- `event-subscriptions_scp_get_connection`
- `event-subscriptions_scp_get_list_connections`
- `event-subscriptions_scp_patch_connection`
- `event-subscriptions_scp_delete_connection`

For subscriptions:

- `event-subscriptions_scp_get_subscription`
- `event-subscriptions_scp_get_list_subscriptions`
- `event-subscriptions_scp_patch_subscription`
- `event-subscriptions_scp_delete_subscription`

The listing says that access from Claude follows the user's existing Sendcloud permissions.